**My editor offers both `/v2/aws` and `/v2/bedrock` under Anthropic's Go module. We're "on AWS", so `aws` is the pick, yes?**

Being on AWS doesn't settle it, since the Anthropic Go SDK has two AWS-related packages for two separate platforms:

```go
// Amazon Bedrock
import "github.com/anthropics/anthropic-sdk-go/v2/bedrock"

// Claude Platform on AWS (beta)
import anthropicaws "github.com/anthropics/anthropic-sdk-go/v2/aws"
```

If your Claude access comes through Amazon Bedrock, `bedrock` is the package you need. The `aws` package serves the product named Claude Platform on AWS, and it is available in beta. Ask whoever set up the account which of the two you were given.